A graduate student, Oksana, makes her first Claude API call from a notebook and wants the answer as one plain string to print and search. What she holds is a response object whose `content` is made of blocks.

A content block is one element of `response.content`, and each has a `type`. The Claude Cookbook recipe "Using Haiku as a sub-agent" (published March 13, 2024) turns a `client.messages.create` response into a string in the Anthropic Python SDK by keeping only the blocks of type `"text"` and joining their `text` values:

```python
response = client.messages.create(model="claude-opus-5-5", max_tokens=4096, messages=messages)
generated_response = "".join(block.text for block in response.content if block.type == "text")
print(generated_response)
```

The `if block.type == "text"` condition skips any block of another type. The recipe applies this line to the answer from Claude Opus 5.5, and the resulting string is what it later searches for the matplotlib code.